**Tokens from Kubernetes, AWS IAM, Google Cloud, or GitHub Actions**

Kubernetes clusters, AWS IAM, Google Cloud, and GitHub Actions are examples of identity providers whose tokens a tunnel stack, the MCP tunnel software in your network, can present under programmatic access. Whichever provider you use has to be known to your organization on Claude Platform first. The record that makes it known is a registered OIDC issuer, added in the Claude Console on the Workload identity page under **Issuers**. MCP tunnels are in research preview.